**Q: We told our Claude API agent to stop writing commentary between tool calls. Can I time the first request and extrapolate?**

One request can't show the effect of this change. Anything that alters what the model sees or writes across a task has to be measured on the project's whole eval, meaning the set of tasks you use to check quality. Dropping commentary changes what the model writes, and in an agent, shorter replies change what happens next, so the first call doesn't stand in for the complete task.

Run the current setup and the changed one on the same eval tasks in the same run. It counts as a win only if the wait fell and quality held on your workload.